# How to pre-warm the Claude prompt cache with the Python SDK

The first user to send a request against an uncached prompt waits through a cache miss. Cache pre-warming loads your system prompt or tool definitions into the prompt cache ahead of that request, which can lower time-to-first-token (TTFT) in latency-sensitive applications.

**Step 1: send a Messages API request with `max_tokens` set to 0.**

```python
client = anthropic.Anthropic()

prewarm = client.messages.create(
    model="claude-opus-5-6",
    max_tokens=0,
    system=[
        {
            "type": "text",
            "text": "You are an expert software engineer with deep knowledge of distributed systems...",
            "cache_control": {"type": "ephemeral"},
        }
    ],
    messages=[{"role": "user", "content": "warmup"}],
)
print(prewarm.stop_reason)  # "max_tokens"
print(prewarm.content)  # []
print(prewarm.usage)
```

The API reads the prompt into the model, writes the cache wherever a `cache_control` breakpoint appears, and returns immediately with no generated output.

**Step 2: supply a placeholder user message.** Any string containing non-whitespace content works, and `"warmup"` is only an example. The text is read in along with the rest of the prompt and never answered.

**Step 3: check the response.** An empty `content` array and a `stop_reason` of `"max_tokens"` are the expected result. The `usage` block is fully populated, and `usage.cache_creation_input_tokens` confirms that a write occurred. A sample warm-up of this kind reports `"cache_creation_input_tokens": 5120`, `"cache_read_input_tokens": 0` and `"output_tokens": 0`.

**Step 4: account for the cost.** If the prefix is not already cached, the warm-up pays a cache write charge just as any other request would. Zero output tokens are billed.